**Options schema of a Claude API wrapper library**

The options schema is the set of request keys a wrapper library accepts from its callers. If it rejects unknown keys, callers cannot choose `prefix_mismatch_behavior: "drop_block"`, the beta setting (`thinking-binding-controls-2026-08-01`) that drops invalidated `thinking` blocks instead of failing the request. This fragment needs to get through:

```json
"thinking": {"block_binding": {"prefix_mismatch_behavior": "drop_block"}}
```

The wrapper also should not hide the preserved-thinking 400. If it catches that error, strips thinking and retries for the caller, it logs that it did.